Kwame trains junior analysts at an investment bank. A model scored well on a public finance test, and a trainee asks why that doesn't prove it can do an analyst's job.

Anthropic's article "How to evaluate new models" points to the gap: public finance benchmarks usually test a sub-skill or a final number, with source text handed to the model. Alex Wang, Applied AI at Rogo, which operates an AI platform for financial firms, said, "Finance holds its people to a higher bar." In Wang's words, "Judgment in finance is exercised even before the core analysis begins, from determining the appropriate sources, whether filings, transcripts or market data, to reconciling the nuances specific to each company or transaction." Kwame can explain that Rogo built its own benchmark, BigFinance Bench, where models work open-book with tools on open-ended research tasks.